**If I drop `audience` from my Anthropic federation rule for Idira SWA, it accepts tokens for any audience, doesn't it?**

It doesn't. A Workload Identity Federation rule without `audience` keeps checking for `https://api.anthropic.com`. Removing the field therefore doesn't switch the check off, and the JWT-SVID, the short-lived identity token that Idira Secure Workload Access (SWA) issues your workload, should still be requested for that audience before it is exchanged for Claude API access.

You can also state the value explicitly in the rule's `match` object as `"audience": "https://api.anthropic.com"`, next to `subject_prefix`. On the workload side, set `jwt_audience` to the same URL in spiffe-helper's `helper.conf`, or request that audience in your token provider if you fetch the JWT-SVID in code.